# Checklist: configuring MCP servers and plugins with TypeScript Claude Agent SDK 0.3.301

Go through these items before a host registers MCP (Model Context Protocol) servers in a session of the TypeScript Claude Agent SDK.

1. **Choose a server name that isn't reserved.** Version 0.3.299 made `initialize`, `mcp_set_servers` and `claim_session` refuse five names: `__proto__`, `__defineGetter__`, `__defineSetter__`, `__lookupGetter__` and `__lookupSetter__`.

2. **Mark tools that must always prompt or never run.** For sdk-type server configs, 0.3.301 added `tools` entries whose `permission_policy` is `always_ask` or `always_deny`. They are applied on `initialize` and on `setMcpServers()`.

3. **Fit descriptions to the right limit.** The limit depends on how the text reaches the model. Tool descriptions sent up front and server instructions had their default limit raised from 2,048 to 4,096 characters in 0.3.296. Descriptions that the model loads through tool search are cut at 16,384 characters after 0.3.295, where the earlier cut was 2,048. In-process SDK servers fall under both. A 6,000-character description therefore exceeds the up-front default but fits when loaded through tool search.

4. **Check built-in tool names in your rules.** Version 0.3.301 exported `BUILTIN_TOOL_NAMES`, the public built-in tool names, and `LEGACY_TOOL_NAME_ALIASES`, their earlier names. Both exist for checking permission rules and tool settings.

5. **Add plugins to the live session.** `Query.reloadPlugins()` gained `addPlugins` in 0.3.301, which lets a host load more plugin folders into a session that is already running.